**Letting a framework do the wiring, or doing it by hand**

A backend lead named Tomasz wants to give an AI application access to his team's Java code. One colleague prefers annotating a few methods and letting a framework assemble the rest. Another wants to construct an asynchronous server himself.

Both routes exist for the Model Context Protocol (MCP), the open standard through which servers offer tools to clients such as Claude for Desktop. The Java MCP server quickstart is a demo based on Spring AI MCP auto-configuration and boot starters, with the Spring AI MCP Server Boot Starter as its reference. It suits the first colleague: methods marked `@Tool` are registered by the auto-configuration. It needs Java 17 or higher and Spring Boot 4.1.x or higher.

The second colleague should go to the MCP Java SDK server documentation at https://java.sdk.modelcontextprotocol.io/, which covers creating sync and async MCP servers manually.